**Finding the right module for a desktop driver symbol**

Ask whether a symbol describes what Claude sends to a tool. If it does, like `BetaComputerKeyInput`, `BetaComputerTypeInput`, `BetaComputerLeftClickInput`, `BetaComputerScreenshotInput` or `BetaComputerCursorPositionInput`, a TypeScript driver for the beta computer toolset gets it from `@anthropic-ai/sdk/resources/beta`. For the class to extend (`BetaAbstractComputerToolset20260801`), the error to throw (`ToolError`), `BetaComputerToolsetOptions`, `BetaToolsetCallContext` and result types, use `@anthropic-ai/sdk/helpers/beta/toolsets`. The Python SDK's locations for inputs and the error look like this:

```python
from anthropic.tools import ToolError
from anthropic.types.beta import BetaComputerKeyInput, BetaComputerLeftClickInput
```